**`--object-prefix` in EFS bucket notifications**

`--object-prefix` is the flag that differs between the two Pub/Sub notifications on each Enterprise Frontier Safeguards (EFS, beta) bucket on Google Cloud:

```bash
gcloud services enable pubsub.googleapis.com --project=BUCKET_PROJECT_ID

gcloud storage buckets notifications create gs://YOUR_BUCKET \
  --topic=efs-cases --event-types=OBJECT_FINALIZE \
  --object-prefix=review-cases/ --project=BUCKET_PROJECT_ID

gcloud storage buckets notifications create gs://YOUR_BUCKET \
  --topic=efs-cases --event-types=OBJECT_FINALIZE \
  --object-prefix=review-notices/ --project=BUCKET_PROJECT_ID
```

Together they keep a platform from missing a Safety Case to review or a Safety Notice. New or updated files send messages to `efs-cases`, and alerts reach a ticketing or on-call tool after you create a subscription for it.